**Choosing a prompt cache lifetime for one Claude Code agent**

A prompt cache TTL, or time to live, can be chosen per agent in Claude Code as of release 2.1.248. The choice is between `"5m"` and `"1h"`, and it is written in the agent's frontmatter. One condition limits it: the per-agent value takes effect only when no subagent TTL setting has been configured. The frontmatter field that carries the value is `experimental.cacheTtl`.